### What happens to replies Claude writes while a summary is still being generated?

**Asker:** Three turns went by in my chat app before the background summary landed. Do they get folded into it? And is their thinking still usable?

**Expert:** They aren't summarized. In background compaction, a Messages API beta enabled with `compact-2026-09-04`, the returned block replaces only the messages you sent in the compaction request. Turns that arrive in the meantime are kept turns, and they follow the block in your history.

Their thinking is valid conditionally. If you send thinking blocks back on a model with preserved thinking, the thinking in those kept turns remains valid only as long as the conditions for kept thinking hold. Timing matters as well: send the swapped history on the first request after the block arrives, so that thinking produced during the wait stays valid.